Some clients never transmit a field whose value is `null`, which matters when erasing a Claude Tag Bundle's instructions. The API would clear them on receiving `null`, but an omitted field means "change nothing", so the old text survives. An empty string also clears them and avoids that risk, so set `instructions` to `""` in the Update Bundle request. This applies to the Claude Tag API, a beta open only to Claude Enterprise organizations.